A marketing engineer, Ingrid, wants to read and edit what people are asked when they sign up in Zoom Events, both for the whole event and for each kind of ticket. While copying permission names she spots what looks like a typo.

The granular OAuth scopes reference in the partner-built Zoom plugin, in Anthropic's knowledge-work-plugins repository, lists registration questions with shared scopes (per-endpoint permissions), whether the questions belong to an event or to a ticket type:

```
zoom_events:read:list_registration_questions
zoom_events:update:registraion_question
```

The first covers both listing endpoints, and the second covers both updating endpoints. The reference spells the update scope "registraion", without the second "t", for the event endpoint and the ticket type endpoint alike, while the listing scope reads "registration". Both scopes are also available with `:admin`, as in `zoom_events:update:registraion_question:admin`.